Hoping to send smaller requests, the builder of a film-location scouting agent includes only the tools used in the last step. After the agent's calendar function returns, the next call fails with ``but no `web_search` tool was provided``.

Claude had called web search, a server tool, alongside the calendar function, and the Claude Messages API deferred the search until the calendar result arrived. The follow-up must repeat the same `tools` array so the waiting tool is still defined. Dropping it gives a 400 `invalid_request_error`, with different names in the message for other server tools.

Two situations call for one more field. When the waiting block is an `mcp_tool_use` block, the follow-up sends the same `mcp_servers` as before. When the response includes a `container`, the follow-up sends the container's ID back. Building every follow-up from the original request settings covers the first two rules.